**Worked Example: Three Share Events in a Zoom Video SDK App on Windows**

This example applies the screen share guide from the Zoom plugin's video-sdk skill (anthropics/knowledge-work-plugins). The app receives share events in `onUserShareStatusChanged`, where `pUser` is the sharing user and `pShareAction` is the share action, the object for that particular share stream. Four statuses can arrive, and the guide says to handle all of them:

```cpp
switch (status) {
    case ZoomVideoSDKShareStatus_Start:   // New share started
    case ZoomVideoSDKShareStatus_Resume:  // Paused share resumed
    case ZoomVideoSDKShareStatus_Pause:   // Share temporarily paused
    case ZoomVideoSDKShareStatus_Stop:    // Share ended
}
```

Suppose three Start events arrive during one session.

In the first, the local user begins sharing. The app compares `pUser` with `session->getMyself()`, finds that they match and returns without subscribing. Skipping this check is what lets users see their own share.

For the second, a remote participant shares an application window. `getShareType()` returns `ZoomVideoSDKShareType_Normal`, the value for a desktop or window share. The app subscribes with `ZoomVideoSDKVideoAspect_Original`, which letterboxes without cropping so that all of the content appears.

The third comes from a remote participant sharing a second camera, so `getShareType()` returns `ZoomVideoSDKShareType_Camera`. Now the app picks `ZoomVideoSDKVideoAspect_PanAndScan`, which fills the window but may crop the edges.

The guide's complete example makes that choice in a few lines, where `type` holds the result of `getShareType()`:

```cpp
ZoomVideoSDKVideoAspect aspect = ZoomVideoSDKVideoAspect_Original;
if (type == ZoomVideoSDKShareType_Camera) {
    // Camera share might benefit from pan-and-scan
    aspect = ZoomVideoSDKVideoAspect_PanAndScan;
}
```

Original is the default in this code, and only a camera share changes it.